`Run`, the helper that executes custom tools in a C# event loop for Claude Managed Agents (beta), must persist two things before the client gains reconnect logic: the call's ID ahead of starting the tool, and the output ahead of sending the result. Both go to storage that outlives the client. `StoreId`, `StoreOutput` and `RunCustomTool` below are functions you write; error handling is omitted.

```csharp
Task Run(BetaManagedAgentsAgentCustomToolUseEvent call)
{
    StoreId(call.ID);
    string text = RunCustomTool(call.Name, call.Input);
    StoreOutput(call.ID, text);
    return client.Beta.Sessions.Events.Send(session.ID, new()
    {
        Events = [new BetaManagedAgentsUserCustomToolResultEventParams
        {
            CustomToolUseID = call.ID,
            Content = [new BetaManagedAgentsTextBlock { Text = string.IsNullOrEmpty(text) ? "(no output)" : text }],
        }],
    });
}
```